A documentary producer has used a short clip from a feature film without a license, and the film's owner has objected. He wants to know what will be weighed in deciding whether the use was allowed. The copyright mode of the infringement-triage skill, from the ip-legal plugin in anthropics/claude-for-legal, sets out fair use under 17 U.S.C. § 107 as four factors analyzed as a whole:

1. Purpose and character of the use, including transformativeness and whether it is commercial or non-commercial.
2. Nature of the copyrighted work, factual or functional versus creative.
3. Amount and substantiality of the portion used.
4. Effect on the market for the original.

The skill has Claude flag these factors and give the balance with "the triage does not conclude", so the producer's attorney makes the actual call on the clip.